The Computer Toolset Quickstart's example driver, from Anthropic, speaks RFB (the VNC protocol) in version 3.7 or newer, and only to a server that offers the `None` security type. It has no support for a VNC password or for older servers. Raw is the only encoding it uses, so each screenshot moves the whole screen uncompressed. At 1280×800 that is about 4 MB, which the README calls fine on localhost and slow elsewhere.